A sports statistics assistant on Claude Opus 5.5 gives subscribers an extra tool for historical records. One fan upgrades while Claude's turn is paused in the middle of server tool work, and the app tries to grant the tool right then. The Messages API does not accept it.

Changing the available tools between turns is done with mid-conversation tool changes, a beta feature that uses `tool_addition` and `tool_removal` blocks in a `role: "system"` message. These blocks can't directly follow a paused `assistant` turn, meaning one that ends in a server tool result. A `system` message in that spot may hold `text` blocks only.

The app should resume the paused turn first, then send the `tool_addition` block in the next `system` message. A plain text instruction, such as a note that the fan is now a subscriber, is accepted right after the pause.